A QA tester confirms that a capture tool starts raw recording and pauses before requesting video, but the output folder stays empty. She needs the remaining things to rule out before filing a bug.

The Zoom plugin's raw video capture guide for the Zoom Windows Meeting SDK lists five more checks for missing frames. The user ID must be valid: not 0, and present in the participant list. That user must have video turned on. The subscription must use the correct data type, `RAW_DATA_TYPE_VIDEO`; the separate `RAW_DATA_TYPE_SHARE` type delivers screen share content instead of camera video. The renderer delegate, the object implementing `IZoomSDKRendererDelegate` that receives frames, must implement `onRawDataFrameReceived()` correctly. Finally, the SDK user needs the required permissions, either as host or co-host or through granted permission.

She can work through the ID, camera, data type, callback and permission checks one at a time.